Mei wrote a parser for her publishing company's Claude token report. For each day it reads the first entry that it finds and moves on, and she is unsure whether that gives the day's full figure.

A response from the Messages Usage API, part of the Claude Usage & Cost Admin API, has a `data` list of buckets, meaning fixed time intervals with aggregated usage. Each bucket has a `starting_at` timestamp and a `results` list. The total for a bucket comes from summing the metrics over all entries in `results`, so Mei should loop over the whole list. In Python, where `response` is the parsed JSON from `usage_report/messages`:

```python
for bucket in response["data"]:
    date = bucket["starting_at"][:10]
    bucket_uncached = bucket_output = 0
    for result in bucket["results"]:
        bucket_uncached += result.get("uncached_input_tokens", 0)
        bucket_output += result.get("output_tokens", 0)
    print(date, bucket_uncached, bucket_output)
```

The first ten characters of `starting_at` give the date label.